Claude's WebFetch tool can sometimes fetch a host that an administrator believed was denied. In sessions behind a self-hosted Agent Proxy, this occurs when the proxy allows the host and the only denial sits in Claude Code's sandbox settings, under `deniedDomains`. The reason is scope: sandbox domain lists govern shell commands that run in the sandbox, so an entry there leaves WebFetch requests to that host unaffected.